On a Mac that carries both a per-user and a computer-wide configuration profile, newer versions of Claude Desktop disregard the per-user one. Any Claude for Government key kept only there would stop being read after an update. To prevent that, the administrator copies every key from the user-level profile into the computer-level (machine) profile and finishes the work ahead of the app update.